If you ask Claude to answer only mentions in a Slack group DM and it can't make the change, check two things. A guest may be among the participants, with Claude running in the conversation under channel-only access. Or an admin may have chosen **Block** for **Channel member edits** at the workspace or organization level. Either condition stops Claude Tag from switching that group DM to mention-only replies.